Four weeks after launching an AI agent for sales questions, a data lead notices it getting more answers wrong, though nobody has edited its instructions. She wonders how something untouched could get worse.

Anthropic's data team ran into the same decline. In its June 3, 2026 article "How Anthropic enables self-service data analytics with Claude", the team reported that its analytics agent's offline accuracy drifted from ~95% at launch to ~65% over a month before it treated skill maintenance as an engineering problem. A skill, in Claude Code, is a folder of markdown that the agent reads on demand. The team's explanation is that these docs describe a data model that changes daily, so without active maintenance they are wrong within weeks. Leaving the docs alone while the tables beneath them change would produce the pattern she is seeing.